Making Claude into "a world-class investment analyst" is the outcome that one Claude marketplace listing claims for its investment analysis plugin when it is combined with other financial MCPs (other financial integrations). The listing says the plugin works well alongside them, and its tagline reads "Perform world-class investment analysis". That listing belongs to Canary Data, and the claims are its own.